Eager to smoke-test, a developer at an agricultural co-op has the new-workspace form open for a crop-report assistant on Claude Platform on AWS. He plans to tick the safeguards option right away and fire a few sample prompts while the storage is still being arranged. The co-op has no Legacy Zero Data Retention (ZDR) arrangement.

Both moves are premature. For an organization without Legacy ZDR, the workspace for Enterprise Frontier Safeguards (EFS, in beta) is created first, on the Workspaces page of the Claude Console, with the **Enterprise Frontier Safeguards** card left unselected. That card needs the co-op's bucket, and the bucket is added only after the workspace exists. The sample prompts have to wait as well: no requests should go to the workspace until EFS has been turned on for it.